**Q: We acquired a company that has its own Anthropic organization. Finance wants fewer AWS accounts, so could both EFS storage buckets sit in ours?**

They can. Customer-owned storage for Enterprise Frontier Safeguards (EFS, in beta) allows several buckets in one AWS account, even when they belong to different Anthropic organizations. Give each organization a bucket and a KMS key of its own, and give each bucket a separate stack or, with Terraform, a separate folder.

Look closely at who has access first. Anyone in that account who can create IAM roles, or who holds wide Amazon S3 and AWS KMS permissions, can read Transcripts and Safety Case files, delete files, and cut off Anthropic's access. Anthropic recommends a dedicated account that holds only the one bucket.